Costs on a board-game rules helper look too high. Prompt caching is on, yet turns keep missing, and the developer finds that the tool definitions are assembled in a different order on each request.

Prompt caching on the Claude API reuses an already processed prefix, meaning the opening part of a request. The prefix is hashed in a fixed sequence: `tools` first, `system` second, `messages` last. A hit happens only when everything up to the cache breakpoint, the point where the cached part ends, equals a recent request byte for byte. Equivalent content in another order does not match, and since `tools` leads the prefix, a change there invalidates the cache for the entire conversation.

The remedy is to send `tools`, `system` and earlier messages identically each time. On supporting models such as Claude Opus 5.6, later instructions can be appended to `messages` with `"role": "system"`.